**A dropdown with one value too many**

Amara is building a settings screen where colleagues pick which callers a tool permits. She filled the dropdown by copying all four versions of the code-running tool and adding one more option, and a reviewer flagged the list as wrong.

The field behind the screen is `allowed_callers`, an optional array on the bash and code execution tool definitions in the beta Claude Messages API (`POST /v1/messages`). It has four permitted values: `"direct"`, `"code_execution_20250825"`, `"code_execution_20260120"` and `"code_execution_20260521"`. The oldest version, `code_execution_20250522`, is a valid tool `type` but is not among the `allowed_callers` values, so she removes it from the dropdown.

A JSON `tools` entry for bash with two permitted values looks like this:

```json
{
  "type": "bash_20250124",
  "name": "bash",
  "allowed_callers": ["direct", "code_execution_20260120"]
}
```